**Q: When I run my prompt in the MCP Inspector, I see my own instructions come back. What am I supposed to be checking there?**

That output is expected. The Prompts tab of the MCP Inspector shows the generated messages that would be sent to Claude, built from your Model Context Protocol (MCP) prompt (the server's pre-written instruction template) and the parameters you entered.

Check two things. First, verify that parameter interpolation works correctly. If your `format` prompt takes a `doc_id` and you entered `outlook.pdf`, the generated user message should contain `outlook.pdf` at the spot where the ID belongs. Second, read the message through and confirm that it contains all the necessary instructions, such as what formatting to apply and which tool Claude should use to edit the document.